**Bearer-token calls through the egress gateway stopped getting their credential right after I set `egress.swap_header_names` to `X-Api-Key`. What happened?**

Your list replaced the default instead of extending it. On self-hosted Claude Managed Agents, `egress.swap_header_names` (environment variable `CMA_EGRESS__SWAP_HEADER_NAMES`) names the request headers in which the egress gateway can put a credential's value, and its default is `Authorization`. With only `X-Api-Key` listed, `Authorization` is no longer one of those headers. Include both:

```yaml
egress:
  gateway_enabled: true
  swap_header_names:
    - Authorization
    - X-Api-Key
```

As with the other `egress.*` settings, the server doesn't start if this one is set without `egress.gateway_enabled: true`.